`client.Beta.Sessions.Resources` groups the Go SDK methods used to replace the GitHub token of a repository mounted on an existing Claude Managed Agents session. `List` comes first and yields the resource ID, for example `listed.Data[0].ID`. `Update` follows, taking that resource ID plus parameters holding the `SessionID` and the new `AuthorizationToken`.

```go
listed, err := client.Beta.Sessions.Resources.List(ctx, session.ID, anthropic.BetaSessionResourceListParams{})
if err != nil {
    panic(err)
}
repoResourceID := listed.Data[0].ID

_, err = client.Beta.Sessions.Resources.Update(ctx, repoResourceID, anthropic.BetaSessionResourceUpdateParams{
    SessionID:          session.ID,
    AuthorizationToken: "ghp_your_new_github_token",
})
```